`ZoomCCInterface.init(...)` and `ZoomCCInterface.setContext(...)` are the two methods that handle SDK initialization and context in the Zoom Contact Center Android SDK, according to the Android Reference Map in the Zoom plugin, a partner-built Claude plugin in the GitHub repository anthropics/knowledge-work-plugins. Both are written against `ZoomCCInterface`, one of the SDK's core types. The map abbreviates their arguments as `(...)` and labels the pair "SDK init/context".